**What a request from Claude's code looks like**

Before connecting Claude to her company's HR lookup service, backend engineer Yuki wants to write a dispatcher. She wonders whether calls made by Claude-written code arrive as one bundled script output that she must parse.

They arrive as structured blocks. With programmatic tool calling (PTC), Claude's code invokes tools from the code execution environment. In the Claude Cookbook PTC tutorial of November 24, 2025, run on `claude-sonnet-4-6`, each such call came as its own `tool_use` block. Every block had a unique ID beginning with `toolu_`, a caller, and a JSON input. One `get_expenses` block had ID `toolu_01Nq2au3W69RmDFZaSdqe6u1` and the input `{"employee_id": "ENG007", "quarter": "Q3"}`.

Using the Anthropic Python SDK, her dispatcher reads the fields from each `BetaToolUseBlock` in `response.content`:

```python
tool_name = block.name
tool_input = block.input
tool_use_id = block.id
caller_type = block.caller["type"]
```